**Go-to-definition, references, hover and diagnostics in Kotlin files**

Jumping to a definition, finding references, reading hover information, and getting diagnostics are all things Claude Code can do in Kotlin files once it has a language server to work with. The setup has two parts: a `kotlin-lsp` executable located on the `PATH`, and an enabled plugin. That plugin comes from Anthropic's `claude-plugins-official` repository and is called kotlin-lsp, the same name as the executable.